**Q: We're federating two identity providers with Claude Platform. One issues 15-minute JWTs and the other issues 2-hour ones. Is there a single limit that both must meet?**

The limit is set per issuer. For Workload Identity Federation, Anthropic computes an incoming JWT's lifetime as `exp` minus `iat` and checks it against the maximum configured on that token's issuer. The default maximum is 1 hour.

Your 15-minute tokens pass with no changes. The 2-hour tokens exceed the default, and because the check uses the full span from `iat` to `exp`, waiting until less than an hour remains doesn't help. Either change that issuer's maximum in the Claude Console, where it is configurable for each issuer, or have the provider issue tokens that last an hour or less.